**Q: Eval runs for my Claude app are slow. Can I batch five prompt and tool fixes into one round? Or does "one change per round" mean editing a single line?**

The unit is one idea per round: a single hypothesis about why cases fail. Its patch may touch several places, so you aren't limited to one line or one file. If one hypothesis calls for edits to both the system prompt and a tool description, those edits belong together.

Five unrelated fixes are a different matter. If the bundled round helps, you won't know which part did the work. If it hurts, you won't know which part to revert. Group edits by the hypothesis they test, and give each unrelated idea its own hill-climbing round.